Editing `.env` was the easy part for a developer at a print shop, whose Claude connection to the job queue was installed with a misspelled hostname. The old spelling is still saved on disk on the main server, and he never requested any new token.

His install is a Claude Enterprise MCP tunnel on Docker Compose with a server certificate that the setup component issues. From the deployment directory on the first host, he removes the stored domain:

```bash
sudo rm data/tunnel-domain
```

Setup must run immediately after. Having no setup token for the correct tunnel, he runs only this:

```bash
docker compose run --rm -T setup
```

With such a token, a different command passes it in as `API_TOKEN`. These steps are skipped when only an added host is wrong, and a research preview tunnel needs release 3.0.0 or later.